The quickest AWS account to get at a plant-care app company is a sandbox that any engineer can request. A developer plans to put the bucket for Claude's safety data there and skip the wait for a new account.

Ask one question first: does anything clean that sandbox? Customer-owned storage, the Enterprise Frontier Safeguards (beta) feature that holds a workspace's Sealed Safety Data in your bucket, depends on the bucket, its key, and the roles. Some test accounts run a cleanup job, and if any one of the three is deleted, the bucket stops working. The team that manages the account can confirm.

Anthropic's recommendation is a dedicated account, containing this bucket alone, that no other Anthropic organization has used for customer-owned storage. An account that also holds other buckets is permitted, provided no automation deletes those resources.